Three sub-questions and forty sources call for different handling in Claude Managed Agents (beta). An agent with a `self` roster and workflows on should send each sub-question to one copy of itself as a self-contained task, then verify and merge the results. Dozens of sources should trigger a workflow run that reads them in parallel. Both instructions belong in the coordinator's `system` prompt. An exception applies to an agent that answers one question at a time and delegates only that question's reading to itself: it sets `workflows: {"type": "disabled"}` and omits the run instruction, unless the question spans hundreds of documents.